The IT director of a university press has set a ceiling on what the whole organization may spend on Claude. Her fear is learning that it was reached only when an editor is stopped in the middle of a job. Spend-threshold alerts in Claude Enterprise, announced by Anthropic on July 2, 2026, give her warning beforehand.

The alerts notify admins at two points: 75% and 90% of an org-level spend limit, meaning the limit set for the organization as a whole. Anthropic's reason for the early notice is that admins get time to raise the cap before anyone is blocked mid-task. She configures the alerts, and when the 75% or 90% notification arrives she can decide whether to lift the limit while editors are still working.